**Four anti-patterns in Claude Managed Agents clients that use async tools**

Each pattern below breaks, or degrades, a Claude Managed Agents session that was created with `async_tools={"type": "enabled"}`. In such a session the agent can keep working and answering messages while tool calls are open.

**The collector.** The client gathers tool calls until it has a full set and then replies to all of them. The set might never fill, because the server can withhold one call until others have answers. Reply to each call without waiting for further ones.

**The outbox.** A chat interface parks what the user types until every open call has finished. Async tools exist so that the agent can respond during those calls. Send each message as soon as it is typed, using `events.send` (`client.beta.sessions.events.send` in the Python SDK), even with calls still open.

**The quiet exit.** The client treats a stream that closed without an error as a finished turn. The server can end a stream cleanly after several minutes with no event, which can happen during a single long call, and a connection can also simply drop. Reconnect until the turn is over, and read the session's event history to pick up whatever arrived in the gap.

**The eager rerun.** The client executes every call that a `session.status_idle` event lists. One call can be listed in several idle events, including a call that the client has already started, so a tool that sends an invoice might send it twice. Being listed in an idle event doesn't show that a call is new. Check the call's event ID against the IDs already started, and run each call once.